An irrigation-advice app for farmers shortens long chats by cutting the oldest turns, and its developer wants to know which Claude models will reject that habit. The behavior in question is the preserved-thinking check. Each `thinking` block's `signature` records the `system` prompt, `tools` and earlier messages, and the Claude API requires a match when the block is sent back. Where the check is enforced, a mismatch returns a 400 by default.

Enforcement differs by model. Claude Fable 5.2, Claude Mythos 5.2 and the 5.6 models enforce it for every account, and they have no record-only mode in which a mismatch passes without the error. Claude Mythos 5.1 enforces it by default. Models without preserved thinking never run the check, so trouble-free truncation on one of them says nothing about how the app will fare on Claude Fable 5.2.